Step 4 of the clinical-trial-protocol skill, part of Anthropic's healthcare plugin in the anthropics/healthcare repository, produces two new files and updates two existing ones.

```
Created:
waypoints/04_protocol_operations.md
waypoints/02_sample_size_calculation.json

Updated:
waypoints/02_protocol_metadata.json
waypoints/intervention_metadata.json
```

The first new file holds Sections 8-11 of the protocol, and the second stores the sample size calculation results. In the protocol metadata file, step 4 is marked complete and a `waypoint_files` object is added. The intervention metadata file also gets step 4 marked complete.